`SubscriptionsListenResultMetaObject` is the type of `_meta` in a `SubscriptionsListenResult`, the result of `subscriptions/listen` in Model Context Protocol (MCP) version 2026-07-28. It extends `ResultMetaObject` by adding one required key, `io.modelcontextprotocol/subscriptionId`, which holds the subscription-stream identifier. All key naming rules from `MetaObject` apply to it.

```ts
interface SubscriptionsListenResultMetaObject {
  "io.modelcontextprotocol/serverInfo"?: Implementation;
  "io.modelcontextprotocol/subscriptionId": RequestId;
  [key: string]: unknown;
}
```